`system` message support is required of every model in a `fallbacks` list when a Claude API request uses mid-conversation changes. Claude Sonnet 5 lacks that support, so it can't be listed on such a request. Per-message effort is itself a `system` message and falls under the same rule. Claude Opus 4.8 ignores per-message effort, with no error. The `fallbacks` list belongs to server-side fallback, the beta that retries a refused request on other models.